**Just checking my reading of the Zoom plugin's AssemblyAI sample for RTMS: the transcriber gets shut down in the leave callback, correct?**

Correct. In the AssemblyAI example of the Zoom plugin (anthropics/knowledge-work-plugins), `transcriber.close()` runs in `onLeave` on the `@zoom/rtms` client. The `transcriber` is the real-time service made with `aai.realtime.createService`. Until then, each audio buffer is forwarded with `transcriber.sendAudio(buffer)` inside `onAudioData`, and the text comes from `transcript.text` in the `"transcript"` handler:

```javascript
transcriber.on("transcript", (transcript) => {
  if (transcript.text) {
    console.log(`[AssemblyAI]: ${transcript.text}`);
  }
});

client.onAudioData((buffer, timestamp, metadata) => {
  transcriber.sendAudio(buffer);
});

client.onLeave(() => {
  transcriber.close();
});
```